### Does the order of setup steps matter for Activity Feed access?

*My runbook draft says: step 1, create a Console Admin API key; step 2, enable the Compliance API. I assumed the key picks up permissions once the feature is on.*

Swap those steps. A Console Admin API key, which an organization admin creates in Claude Console, can read the Compliance API Activity Feed through the `read:compliance_activities` scope. The key carries that scope only if the admin creates it while the Compliance API is enabled for the organization. Following your draft, the key is created while the feature is off, so it lacks the scope.

The corrected runbook enables the Compliance API first and creates the key second. If someone has already followed the old order, have an organization admin create a new key now that the API is on.